Priya has just taken over identity work for her company's Anthropic organization, and her first question is simple: which outside token issuers are already set up? The rest of her infrastructure lives in Terraform, so she would like the answer to come from there too.

The Anthropic Terraform provider has a data source for this, `anthropic_federation_issuers`. It lists the organization's federation issuers and returns them in `items`, a read-only Attributes List.

```hcl
data "anthropic_federation_issuers" "all" {}

output "issuers" {
  value = data.anthropic_federation_issuers.all.items
}
```

For a configuration that uses `source = "anthropics/anthropic"`, the provider's only official source address, `terraform init` installs it from the Terraform Registry. The provider is in public beta, and Anthropic notes that breaking changes may require updates to a configuration.